The GleanMark plugin, according to its Claude marketplace listing, connects Claude to the U.S. trademark record with live access. The listing puts the coverage at over 14 million USPTO filings. Alongside those filings, the plugin reaches the proceedings of the TTAB, which is the Trademark Trial and Appeal Board, and the opinions issued by that Board.